The `<info quarter="...">` XML tag wraps each Claude Haiku 5.5 sub-agent's output in the Python Claude Cookbook recipe "Using Haiku as a sub-agent" (March 13, 2024). Each item in `extracted_info_list` is a tuple, with `info[0]` the extracted text and `info[1]` the PDF path. The loop parses the quarter from the file name and appends the tagged text to one string, producing entries such as `<info quarter="Q4">...</info>`.

```python
extracted_info = ""
for info in extracted_info_list:
    extracted_info += (
        '<info quarter="' + info[1].split("/")[-1].split("_")[1] + '">' + info[0] + "</info>\n"
    )
```